Plan mode in Claude Code can use a different model from the rest of the session, as with the `opusplan` and `haiku` aliases. On Amazon Bedrock, Google Cloud's Agent Platform, Microsoft Foundry, and Mantle, a specific rule applies when the `availableModels` allowlist blocks the version you would plan with. If you pinned that blocked version, plan mode stays on the session's model.